**Q: I'm building a Windows meeting bot on Zoom's Meeting SDK, and I assumed raw audio only comes as one stream with everybody blended together. Is there really no way to get a single speaker?**

There is a way. `IZoomSDKAudioRawDataDelegate`, the interface that receives raw audio in the Zoom Meeting SDK for Windows, has a callback for each case. `onMixedAudioRawDataReceived(AudioRawData* data)` delivers PCM audio mixed from all participants. `onOneWayAudioRawDataReceived(AudioRawData* data, uint32_t node_id)` delivers audio from one specific participant.

The example in the partner-built Zoom plugin's Windows Meeting SDK skill saves only the mixed audio. It appends `data->GetBuffer()`, with length `data->GetBufferLen()`, to a binary file named `audio.pcm`:

```cpp
void onMixedAudioRawDataReceived(AudioRawData* data) override {
    std::ofstream pcmFile("audio.pcm", std::ios::binary | std::ios::app);
    pcmFile.write((char*)data->GetBuffer(), data->GetBufferLen());
    pcmFile.close();
}
```